Four causes currently explain why a request to have an MCP server's authorization server trust an identity issuer ends without a clear answer. An error at Anthropic, which leaves it unknown whether the request went out, is "internal_error". A redirect, which is not followed, is "authorization_server_redirected". An answer that could not be understood is "authorization_server_invalid_response". An unreachable server, a timeout, a server error or an answer too long to read is "authorization_server_unavailable". The Claude Compliance API (GET `/v1/compliance/activities`) reports these in `result_code` of `mcp_server_managed_auth_issuer_registered` when `outcome` is "unconfirmed", and it may add codes later.